Ravi's engineering director asked why the Model Context Protocol (MCP) project bothered writing formal rules for its groups. Ravi had seen volunteer efforts elsewhere stall over who could say yes, and he suspected a similar story.

SEP-2149, the governance and charter proposal created on 2025-01-15 (status Final, kept as a historical record), lists the problems found through community interviews and feedback. Three concern decisions. Authority was unclear: a working group could not always tell what it could decide autonomously and what needed Core Maintainer approval, Core Maintainer being an org-wide contributor role, which caused hesitation and bottlenecks. Decision-making was inconsistent: one meeting's decision could be contradicted in another, with no clear resolution process. Escalation paths were missing: stuck groups ended in prolonged disagreements or abandoned initiatives. Ravi can tell his director that SEP-2149 answered these with shared governance rules and a standard charter template.